**If I pass an OpenAI parameter that Claude doesn't support, I'd expect a failure that tells me so. Can I treat a successful response as proof my settings applied? Thinking of `reasoning_effort` in particular.**

No. The OpenAI SDK compatibility layer for the Claude API ignores `reasoning_effort`, so changing its value changes nothing in the request that Claude handles. Most other unsupported fields are treated the same way: they are ignored and no error is raised.

"Most" matters here, because some unsupported inputs do fail loudly. An `input_audio` or `file` content part returns a 400 error, for example, as does a `response_format` of `json_object`. When you compare models through the layer, check how each field behaves instead of inferring support from a successful call.